**Q: If the Claude API is forced to answer in a fixed JSON format, where does the model do its working? Do I need a "scratchpad" key in my output?**

Thinking is the place for that work. `output_config.format` works in a request that has thinking on, and the two divide the response between them. The text block holds only the JSON, with no explanation before or after it, so Claude works out the answer in its thinking.

For a task such as classifying an ambiguous bug report, keep thinking on, for example with `{"type": "adaptive"}` on a model that accepts it, such as Claude Opus 4.8. Then read the result from the text block. Whether you can read a summary of the reasoning depends on `thinking.display`.